Claude Platform's Skills API is a set of eight HTTP operations rooted at `/v1/skills`. Four act on skills: Create Skill (`POST /v1/skills`), List Skills (`GET /v1/skills`), Get Skill (`GET /v1/skills/{id}`) and Delete Skill (`DELETE /v1/skills/{id}`). The other four act on a skill's versions and sit under `/v1/skills/{id}/versions`: Create Version and List Versions use that path with `POST` and `GET`, while Get Version and Delete Version append `/{version}` and use `GET` and `DELETE`.